**Q: Our proxy expects bearer tokens. Which header does the Claude Office add-in use, and can I change it?**

On the LLM gateway path, Claude for Microsoft 365 (the add-in for Excel, PowerPoint, Word, and Outlook) puts the gateway token in the `x-api-key` header by default, and it does so with every request. An admin can change this in the add-in's manifest, the file uploaded to Microsoft 365 to deploy the add-in, with this setting:

```
gateway_auth_header: authorization
```

With that setting in place, the add-in sends the token as a bearer token instead of using `x-api-key`:

```
Authorization: Bearer <token>
```

For a gateway that expects bearer tokens, set `gateway_auth_header: authorization`. For one that reads `x-api-key`, the default already fits.